**Q: Getting a 400 that says "bound to a different conversation" on Claude Sonnet 5.6. It is the same conversation. I only tweaked the system prompt midway.**

That tweak is the cause. Whenever you send a thinking block back to Claude Sonnet 5.6, the Messages API runs a prefix check: it verifies that everything ahead of the block is unchanged. The check covers the system prompt, the tools and every earlier message. A request that fails it gets the "bound to a different conversation" 400 error by default.

Fix it by making the conversation append-only, adding new content without altering what came before. If an edit can't be avoided, a stopgap is to send the `thinking-binding-controls-2026-08-01` beta header and set `prefix_mismatch_behavior` to `"drop_block"` inside `thinking.block_binding`, which drops the failing blocks.